The Addepar MCP connector, listed on the Claude marketplace, provides 15 tools for bringing Addepar portfolio data into Claude. Eleven have names beginning with `get_` and four begin with `search_`. The full list is:

```
get_all_entities
get_current_user
get_exposure
get_ownership_graph
get_performance_attribution
get_portfolio_attribute_metadata
get_portfolio_data
get_private_fund_cash_movements
get_transaction_attribute_metadata
get_transactions
get_upcoming_private_fund_capital_activity
search_addepar_product_docs
search_entities
search_portfolio_query_attributes
search_transaction_query_attributes
```